**When a JWT comes in, how does a Claude API federation rule decide whether it qualifies? If I fill in several match fields, is passing one of them enough?**

Passing one is not enough. In the Claude API, the `BetaFederationRuleMatch` object answers the question of whether an incoming JWT (JSON Web Token) qualifies for a federation rule, and all of its populated fields must pass. Fields that you omit are skipped, so they play no part in the decision. For example, if a match populates both `subject_prefix` and `claims`, the JWT has to satisfy both, while an omitted `condition` field is simply not evaluated.